**Can I copy an advisor example that uses `claude-opus-5-6` as is?**

*New here. A teammate pasted me this entry for the Claude API's beta advisor tool, and I assumed it would run for any account:*

```json
{"type": "advisor_20260301", "name": "advisor", "model": "claude-opus-5-6"}
```

It doesn't run for every organization. The `model` in that entry is the advisor, the stronger model that guides the one writing the response, and Claude Opus 5.6 requires data retention in that role. If your organization doesn't meet the requirement, the request fails with `400 invalid_request_error`. The fix is to switch the advisor to Claude Opus 5.5:

```json
{"type": "advisor_20260301", "name": "advisor", "model": "claude-opus-5-5"}
```

The pairing rule still applies after the swap: the advisor must be at least as capable as the executor named in the request's top-level `model`.